While reviewing a pull request for a chess-coaching server written in Go, Hana sees `/v2` added to two Anthropic paths: one in the imports, one in the tool-install script. She asks whether the author pointed the project at a fork.

Both paths are Anthropic's own. Go requires the path of a module at major version 2 or later to end in that version. The Go SDK and the `ant` CLI both reached version 2.0.0 as their first releases on Claude API version `2026-10-21`, so each has a new module path:

```text
Go SDK:  github.com/anthropics/anthropic-sdk-go/v2
ant CLI: github.com/anthropics/anthropic-cli/v2
```

Code that imports the SDK has to use the first path. Anyone installing the CLI with `go install` needs the second, because the old CLI path keeps delivering the latest v1 release without any error or warning.